An orchestra's librarian relies on three small scripts that have Claude click through a desktop score database. One uses Claude Opus 4.6, one Claude Opus 4.5 and one Claude Sonnet 4.6. A volunteer developer is consolidating them onto AWS and wonders whether each needs separate treatment.

For the computer use tool, which gives Claude screenshots and mouse and keyboard control, the three models share the same rules. All are in beta, work only with the `computer_20251124` tool version and need the `computer-use-2025-11-24` header on each request. They are listed on the Claude API, Claude Models on Google Cloud (Anthropic managed and Google managed), Microsoft Foundry (hosted on Anthropic), Amazon Bedrock (bedrock-runtime) and Claude Platform on AWS. Amazon Bedrock and Microsoft Foundry (hosted on Azure) list none of them, so her AWS choices are bedrock-runtime or Claude Platform on AWS. Opus 4.5 is also deprecated on Anthropic-operated platforms.